**We replaced the connect token on our Claude Enterprise MCP tunnel a while ago. Does that affect which Secrets I delete from the Helm install now?**

It does, because a Secret's name changes when you replace a connect token or your own certificate authority (CA). List what exists with `kubectl -n mcp-tunnel get secrets`, and find the `mcp-tunnel` Secret plus each one you created for a token, CA, or certificate:

- `mcp-tunnel`: the CA and server certificate that setup stored
- `tunnel-connect`: the connect token
- `tunnel-setup`: the setup token
- `tunnel-ca`: your own CA
- `tunnel-tls`: your own server certificate

Then edit this command so it names every Secret you found:

```bash
kubectl -n mcp-tunnel delete secret mcp-tunnel tunnel-connect
```

Substitute your install name if it isn't `mcp-tunnel`.